**I enabled `disableSideloadFlags`, so developers can't add their own MCP servers to Claude Code anymore, right?**

Not quite. `disableSideloadFlags` is a managed setting, available in Claude Code v2.1.193 or later, that rejects the `--mcp-config`, `--plugin-dir`, `--plugin-url`, and `--agents` startup flags. It closes the command-line flag route, but users can still add MCP servers by running `claude mcp add` or by using a `.mcp.json` file.

For control over individual servers, set `allowedMcpServers` as well. That key is an allowlist of the MCP servers users can add. The two settings do separate jobs: `disableSideloadFlags` blocks flags passed for a single run, while `allowedMcpServers` determines which servers are permitted.